**Q: Zoom Video SDK on Linux: broadcast vs. direct message on the command channel. Which calls?**

Both use `sendCommand()`, and the first argument decides the audience. According to the Linux example in the partner-built Zoom plugin from Anthropic's knowledge-work-plugins repository, the sender first obtains the channel with `getCmdChannel()`. Passing `nullptr` broadcasts to all participants in the session, while passing a user object targets that one user.

```cpp
m_cmdChannel = m_sdk->getCmdChannel();
m_cmdChannel->sendCommand(nullptr, command.c_str());  // broadcast
m_cmdChannel->sendCommand(user, command.c_str());     // targeted
```

On the receiving side, the message arrives through the `onCommandReceived(sender, command)` callback, which the example overrides in a class derived from `IZoomVideoSDKDelegate`. The callback supplies both the sending user and the command text. Make the sending calls from the GLib main thread, as the Linux SDK requires.